After turning on automatic backups, the maker of a locksmith-apprentice quiz app deleted the screen that explains a declined question. A week later some students saw a blank card.

The app uses server-side fallback (beta) on the Claude API with `fallbacks: "default"` and the header `server-side-fallback-2026-07-01`. That setting doesn't guarantee an answer, and a refusal still comes back in these cases:

- The selected model declines as well. Default routing goes one level deep, so its refusal is the response.
- The refusal's category has no recommended model, or is excluded from server-side fallback.
- The caller can't access the routed model. Such models are dropped with no error, and if none remains for the category, the refusal stands.

If the requested model has no fallback models at all, the request runs on that model alone. The explanatory screen needs to return.